Neither `web_search` nor `web_fetch` is subject to a sandbox's network rules on self-hosted Claude Managed Agents. The inference provider runs each search and each fetch, which places both tools outside your sandboxes. To limit the sites that agents read, a server offers `web_tools.allowed_domains` or `web_tools.blocked_domains`, though those lists don't limit search queries.